**Pushing large files before continuing in the cloud**

Fatima builds 3D training simulations, and her repository stores models with Git LFS. She is about to click "Continue in cloud" in a Code session, assuming that the repository's Git hooks will run as they do in her terminal.

They won't. Claude Desktop v2.42304.0 (2026-10-15) changed the Git operations that the app runs for the user so that they no longer run repository Git hooks. Those operations are the commit and stash around a branch switch, the in-folder branch switch, and the push behind "Continue in cloud".

Fatima pushes her Git LFS objects from a terminal first and then continues in the cloud. A hook that her team relies on at commit time is also skipped when the app commits around a branch switch.